Between patients, a physiotherapist keeps his admin grouped under headings: supplies, continuing education, clinic paperwork. One heading has an outdated name, he needs a new one for a conference he is organising, and each morning he wants a written plan for the day that he can adjust when appointments move.

The Taskaid connector for Claude covers both the grouping and the plan. Taskaid is a personal workspace for task management and day planning. With it connected, Claude can read his lists and their notes, create a list, rename a list, or change a list's note. Claude can also read the plan for a day, write it, or edit it. He could ask for a new "Conference" list, a rename of the old heading, and an edit to today's plan after a cancellation.